The User profiles page of the Claude Console isn't a real-time view. For customers in Claude Platform OAuth linked billing (beta), its **Requests**, **Tokens** and **Your spend** figures refresh about once an hour, and an individual request can take a few hours to appear. Don't use these figures to stop a customer's usage at an amount that you choose, because the customer's own spend caps do that.